An app that sends a product photo with the instruction "write a catalog description" needs image input and text output. An app that expects a generated picture in reply needs image output. The first design matches Claude Fable 5.1 (`claude-fable-5-1` on the Claude API), which accepts images alongside text. The second does not, because every Claude Fable 5.1 response is text.